An invented table of payment limits by claims role, rules for escalating payments and setting reserves, fill-in customer letters with placeholders like `[DATE OF LOSS]`, and regulatory and timeline requirements all appear together in one piece of sample data on GitHub. They make up Sections 6 to 8 of an internal claims manual for Acme Insurance, a company that is fictional. The document is titled "Auto Claims Adjudication Manual", and Anthropic keeps it in the claude-cookbooks repository at the path `cost_optimization/assets/policy_manual.md`.